**Q: My colleague and I keep arguing over what long-run growth number to plug in after the forecast ends. What does Anthropic's dcf-model skill consider reasonable?**

That number is the terminal growth rate, and the dcf-model skill in the anthropics/financial-services repository sorts it into three bands. Conservative is 2.0-2.5%, which the skill ties to the GDP growth rate. Moderate is 2.5-3.5%. Aggressive is 3.5-5.0%, and it is reserved only for market leaders. The skill also sets a ceiling: the terminal growth rate should not exceed the risk-free rate or long-term GDP growth. For its cost of equity calculation, the skill takes the risk-free rate to be the current 10-year Treasury yield.